**Support thread: "Can we raise our batch limit before the quarterly backfill?"**

**Data engineer:** We have a large batch backfill coming on Claude Platform. How do I see our batch limits, and can I bump them from a script?

**Platform admin:** Seeing them is easy with the Rate Limits API. With an Admin API key in `ANTHROPIC_API_KEY`, run this in Python:

```python
client = anthropic.Anthropic()

rate_limits = client.organization.rate_limits.list(group_type="batch")
for entry in rate_limits:
    print(entry.group.type, ", ".join(entry.models) if entry.models else "")
    for limit in entry.limits:
        print(limit.type, limit.value)
```

The loop pulls extra pages by itself. Keep the check on `entry.models`, since that field may be null.

**Data engineer:** And raising the organization's numbers?

**Platform admin:** The API can't do that. Its only write is Set Workspace Rate Limits, which sets or clears one workspace's overrides for a single rate limit group per call. Higher organization limits have to be requested separately, so start that now if you need them.

**Data engineer:** What can change on our workspace's batch group, then?

**Platform admin:** One limiter type: `requests_per_minute`. Web search is similar, with only `tool_uses_per_second`. If an old override is holding your workspace below the organization's value, send that type with a `null` value to clear it, and you inherit the organization's limit again. Clearing works for any of the settable types on `model_group`, `web_search`, and `batch` groups alike.

**Data engineer:** I also want a model's workspace limit adjusted, just once. Do I need code?

**Platform admin:** No. On the Claude Console's Rate limits page, select your workspace in the **Workspace** dropdown menu and click **Edit** next to the model. One caveat for the other team: setting workspace rate limits isn't available on Claude Platform on AWS.